The Vega platform is an agentic cyber defense system that runs a four-stage loop: detection, triage, investigation and optimization. It performs this work directly on security data where that data already lives, without ingestion or centralization. Claude serves as a reasoning engine behind the loop, as described in the Claude customer case study on Vega, a North American cybersecurity startup.